**Four possible outcomes for a batched request in the Claude API**

A request inside a Claude API Message Batch can have one of four kinds of processing result: succeeded, errored, canceled or expired. Each kind has its own type, namely `MessageBatchSucceededResult`, `MessageBatchErroredResult`, `MessageBatchCanceledResult` and `MessageBatchExpiredResult`, in that order. The type that covers all four alternatives, and stands for the processing result of the request, is `MessageBatchResult`.

```
MessageBatchResult = MessageBatchSucceededResult or MessageBatchErroredResult or MessageBatchCanceledResult or MessageBatchExpiredResult
```